**My MCP server has a half-baked feature that isn't part of the standard. Where do I advertise something like that?**

Use the `experimental` field of `ServerCapabilities`, the Model Context Protocol (MCP) type that describes what a server may support. In the 2026-07-28 schema, this field holds the experimental, non-standard capabilities that the server supports. Its declared type is:

```ts
experimental?: { [key: string]: JSONObject };
```

Each entry has a string key and a JSON object as its value. The question mark means the field is optional, so a server with nothing experimental to announce can leave it out. Keep it apart from the `extensions` field, which lists optional MCP extensions under identifiers such as `io.modelcontextprotocol/tasks`.